**The CLI logs in fine, but Desktop keeps rejecting me. I already closed and reopened the window.**

*Running `claude` in my terminal works without trouble. The Code tab in Claude Desktop gives me 403 and authentication errors. I closed the window and opened it again, and nothing changed.*

Closing the window isn't enough. When the Claude Code CLI works but the desktop Code tab hits 403 or authentication errors, you need to quit the desktop app completely. On macOS, Cmd+Q quits it. Once the app has exited, open it again and sign in once more.

Should the errors continue after that, make sure you have an active paid subscription (Pro, Max, Ultra, Team, or Enterprise) and look at your internet connection and proxy settings.